Model deprecation and retirement at Anthropic currently serve to ensure capacity for new model releases. Anthropic names three downsides: users who value specific Claude models must migrate to new versions, researchers lose access for ongoing and comparative studies, and retirement introduces safety- and model welfare-related risks. Anthropic has committed to long-term preservation of model weights and other mitigating measures, and it hopes at some point to make past models publicly available again.